**"Understanding the business value of Claude Code"**

Dated December 3, 2026, "Understanding the business value of Claude Code" is an article in which Anthropic shared findings from a study by IDC. Anthropic sponsored the study. It looked at four enterprises, covering how they use Claude Code across the software development life cycle and what value they have realized from doing so.